Body or header? The right location for an end customer's `uprof_` user profile ID depends on how the request reaches Claude. Traffic sent through Amazon Bedrock puts the ID in the request body. Code that uses OpenAI SDK compatibility does the opposite: if it adds `user_profile_id` to the body of a call to `/v1/chat/completions`, the field is ignored. Those calls need the ID in a header, and that header is `anthropic-user-profile-id`.